**Q: In the Claude Desktop SSH allowlist, does `*.example.com` leave out the bare `example.com`? Should I list both?**

One entry is enough. In the managed setting `sshHostAllowlist`, which limits the hosts that Desktop SSH sessions can connect to, `*.example.com` matches `example.com` itself plus every subdomain. A lone `*` matches any host. Any other pattern must match exactly, and it is compared with the hostname after `~/.ssh/config` resolution. All patterns are case-insensitive.

```json
{
  "sshHostAllowlist": ["*.devboxes.example.com", "bastion.example.com"]
}
```

With this list, Claude Desktop allows `devboxes.example.com`, all of its subdomains, and the exact host `bastion.example.com`.